One flaw, carried from a scan to a draft fix, was the scope of Anthropic's Level 1 security workshop. The next level gives Claude a larger job: applying a threat model, clearing a realistic backlog of scanner findings, fixing those findings through tests and pull requests, and tracking down each additional location of the same flaw. That follow-on session is "Claude for Security Leaders, Level 2."